**Where asset-comps first describes the drug under study**

In Phase 1 of the asset-comps skill (anthropics/life-sciences on GitHub), the drug at the center of the analysis is profiled by name, company, indication, target, mechanism, regional stage, headline clinical data, stated timeline and sources. Two fields carry conditions:

```json
"indication": "[the indication; add (assumed) only if the run chose it]",
"stated_timeline": "[company-stated milestones, or Not publicly available]"
```

This profile is the `subject_asset` object. It sits beside `competitors`, `threat_summary` (names under `level_1` through `level_4`) and `anomaly_flags` at the top level of `enumeration.json`.